Two relative file paths and one empty list tell the weekly Field monitor deployment in Claude Managed Agents what it works with. The path `./agent.md` leads to the agent definition and is the value of `agent`. The path `./environment.yaml` leads to the environment and is the value of `environment_id`. The empty list means that no vault is listed, and it is assigned to `vault_ids`.

```yaml
agent: "./agent.md"
environment_id: "./environment.yaml"
vault_ids: []
```